**Q: Before I lean on the extra request options in the Anthropic PHP SDK, is there anything I shouldn't put in them?**

Two rules apply to the options that `RequestOptions::with()` offers for adding values to a request.

The first concerns betas. Don't send an `anthropic-beta` header through `extraHeaders`. Call a beta method and list the betas in its `betas` parameter.

The second concerns query parameters. Each one belongs in a single place, either as a documented parameter of the method or in `extraQueryParams`. This call already sets `limit` as a documented parameter:

```php
$page = $client->beta->messages->batches->list(limit: 20);
```

Adding `limit` to `extraQueryParams` on the same request would break the second rule, so choose one location for it.